On Monday morning, Tunde, a backend developer at a logistics firm, opens Claude Code and cannot recall which files he edited on Friday or why he picked one approach over another. He would like Claude to already know, without him keeping notes by hand.

The Remember plugin for Claude Code handles this in three automatic steps. It captures each session, compresses it through Claude Haiku into tiered daily logs, and reloads context when a new session starts. According to the plugin's listing on the Claude marketplace, Claude then remembers earlier work: the files that were changed, the decisions that were made, and where things left off. No manual effort is needed. With Remember installed before Friday's work, Tunde can simply start a new session on Monday and Claude will already have context from that previous work.